**The DocSend connector for Claude: an overview**

The Claude marketplace lists a connector for Dropbox DocSend. Its purpose is to connect DocSend to Claude so that a user can manage document workflows and data rooms, analyze engagement, and take action through natural language. The listing summarizes it in one line: "Manage data rooms, track engagement, and move deals forward with Dropbox DocSend in Claude".

Access is bounded by what the user already has. According to the listing, Claude works with the user's authorized DocSend Spaces, content, links, permissions and engagement data, and it does so while respecting the user's existing access controls.

The connector's tools are the named operations that it makes available to Claude. Most of the names refer to the Space, one of the DocSend objects that the connector handles. Seven tools create or update Spaces and their parts. Four of them create: `create_space`, `create_space_folder`, `create_space_group` and `create_space_link`. Three update: `update_space`, `update_space_group` and `update_space_link`. Spaces, groups and links therefore each have both a create tool and an update tool, while folders have a create tool only under this naming pattern.

A further six tools cover listing, permissions, engagement and contacts. Four begin with "list": `list_spaces`, `list_space_events`, `list_visits` and `list_space_permissions`. The remaining two are `set_space_permission_visibility` and `search_contacts`.